# Code review: handing a Claude Tag channel back to its Slack owners

**Pull request goal:** stop managing the incidents channel with Anthropic's Terraform provider and leave it working in Claude Tag. The Claude Tag API behind these resources is a beta for Claude Enterprise organizations.

**Proposed change:** delete the `anthropic_beta_claude_tag_slack_channel.incidents` resource block and the channel's `anthropic_beta_claude_tag_bundle_target` block, adding nothing in their place.

**Comment 1, on the channel block.** Deleting the block asks Terraform to destroy the resource, which is the path for removing a channel from Claude Tag. The goal here is to keep the channel, so please replace the block with this and then run `terraform apply`:

```hcl
removed {
  from = anthropic_beta_claude_tag_slack_channel.incidents

  lifecycle {
    destroy = false
  }
}
```

The value of `from` is the address of the resource block being replaced.

**Comment 2, on the bundle target.** That resource is what attaches a Claude Tag Bundle. If Terraform destroys it, the Bundle is detached. Since the owners want the attachment to stay, it needs its own `removed` block with `destroy = false`. A channel with several bundle targets needs one per resource.

**Comment 3, on the motivation.** The description says the owners' manual edits keep disappearing. That is expected while Terraform manages the channel, as each apply undoes most changes made outside Terraform. Releasing the channel fits if hand edits are wanted. If the team would prefer the configuration to stay in charge, keep the resources and use Claude Tag read-only mode, which blocks most manual edits up front.